Being unable to sign in to Claude does not block a person from exporting their data, deleting their account or getting help with a subscription. Anthropic assists with all three in that situation. The request begins at the Claude Help Center, where the message icon at lower right starts a conversation, and the choice to make there is "I can't login."